**Q: I assume that when most contracts land in one category, the `/tabular-review` skill in the corporate-legal plugin treats the minority answers as mistakes. Is that right?**

No. The skill, from Anthropic's claude-for-legal repository, has Claude check `classify` columns (those answered from a fixed options list) for clusters during normalization, but a minority is not presumed wrong. Its own illustration draws the line. When 180 documents say `consent_required` and 20 say `consent_not_unreasonably_withheld`, the split is probably real. When 195 say `consent_required` and only 5 say `freely_assignable`, Claude should look at those 5, because they are either genuinely different contracts or misclassified ones. Examining them is how Claude finds out which explanation applies.